**I figured only the Zod helper rewrites schemas, and the plain-JSON one in the Claude TypeScript SDK passes mine through untouched. Correct?**

That's mistaken. For structured outputs, `jsonSchemaOutputFormat()` transforms the schema by default, in the same way `zodOutputFormat()` does. Sending it unchanged is opt-in, through an optional second argument:

```typescript
import { jsonSchemaOutputFormat } from "@anthropic-ai/sdk/helpers/json-schema";

const schema = {
  type: "object",
  properties: { label: { type: "string" } },
  required: ["label"],
  additionalProperties: false
} as const;

jsonSchemaOutputFormat(schema);                       // transformed
jsonSchemaOutputFormat(schema, { transform: false }); // sent unchanged
```

Either result goes in `output_config.format` on `client.messages.parse()`. With `{ transform: false }`, the API receives exactly what you wrote, so set `additionalProperties` to `false` on every object and remove unsupported features, which return a 400 error.